Someone looking for regulatory-capital functions to use with Claude will find a set of 30 in the Claude marketplace. According to the listing, they span Basel III/IV, FRTB, ICAAP/SREP, MiFID II, EMIR, Solvency II and CRR2. The plugin that offers them is called Pyvar Regulatory, and its marketplace page is claude.com/marketplace/plugins/pyvar-regulatory.